A supplier quality engineer has two questions about a cracked housing: has this happened before, and did the last fix work? She expects a single field to settle both.

The nonconformance report (NCR) contract in the claude-for-manufacturing plugin splits them across two required fields. `recurrence` judges whether a fix held. `prior_ncrs_found`, an integer, says whether the problem happened before. It counts the prior NCRs that the search found on the same part, defect, process or supplier, whatever `recurrence` says.

One exclusion affects her count: an NCR whose part label failed the dataset's NCR-to-work-order check is not counted. To learn whether the housing has a history, she reads `prior_ncrs_found`, and to learn whether an earlier fix held, she reads `recurrence`.